**Q: My PATCH to a Salesforce Account came back as a 204 with nothing in it. I assume that means the update worked? And while I'm here, is DELETE permanent?**

Your assumption is correct. In the Salesforce REST API, as the salesforce-api skill in Anthropic's claude-tag-plugins repository describes it, `PATCH /sobjects/{type}/{id}` updates a record and returns `204 No Content`. To see the new values, read the record with `GET /sobjects/{type}/{id}`, which accepts an optional comma-separated `fields` param and returns all fields when it is omitted.

`DELETE /sobjects/{type}/{id}` is a soft delete: the record goes to the recycle bin, where it is kept for about 15 days, and the call also returns `204`. Creating a record is the write that returns a body: `POST /sobjects/{type}` takes a field map and responds with `{id, success, errors}`.